**Checking connectivity before authenticating with the Zoom Windows Meeting SDK**

To find out whether connectivity is behind an authentication problem, a developer can try to reach zoom.us or check the internet connection. The check runs ahead of `SDKAuth`, the SDK call that submits the JSON Web Token. It follows three earlier steps that cover the token, the `SDKAuth` return value and the `onAuthenticationReturn` callback. This network test closes the troubleshooting list in the Windows Meeting SDK authentication guide of the partner-built Zoom plugin, in Anthropic's knowledge-work-plugins repository.